**New to `drop_block_probe.py`: which runs does it offer?**

The script replays captured Claude API requests, one conversation per file, to test preserved thinking. That check, on models such as Claude Fable 5.1, invalidates thinking blocks whose earlier conversation was edited. There are four useful runs:

```text
python3 drop_block_probe.py captures/ --dry-run
python3 drop_block_probe.py captures/ --yes --count-tokens --mode error
python3 drop_block_probe.py captures/ --yes --json probe.json
python3 drop_block_probe.py captures/ --yes --mode error
```

The first validates the capture and prints the plan without sending anything. The second is the free pass on the token-counting endpoint, where 400s mark breaks. The third is the `drop_block` replay, in which mismatched blocks are removed and the request continues. The fourth sets `prefix_mismatch_behavior` to "error" so you can read the 400 text.